A student has just finished a trial in which an agent browsed GitHub with a token stored for a fictional user. Five resources are left over, and she wants a worked example of the order in which to put them away.

The Claude Cookbook's Managed Agents production tutorial, published April 8, 2026, ends with such a sequence in Python. It first waits for the session to be idle, then archives the session, the environment, the agent, the credential and finally the vault that holds the user's credentials.

```python
from utilities import wait_for_idle_status

wait_for_idle_status(client, session.id)
client.beta.sessions.archive(session.id)
client.beta.environments.archive(env.id)
client.beta.agents.archive(agent.id)
client.beta.vaults.credentials.archive(credential.id, vault_id=vault.id)
client.beta.vaults.archive(vault.id)
```

`wait_for_idle_status` comes from the cookbook's own `utilities` module, while `client` is an `Anthropic()` instance. The credential precedes the vault because archiving a Claude Managed Agents vault does not automatically archive its credentials.